IP allowlist entries (beta, Claude Platform and Claude Enterprise) may be IPv4 or IPv6, and each one describes either a single address or a CIDR range, meaning a block of addresses written with a prefix length after a slash. `203.0.113.5` is a single address, `203.0.113.0/24` is an IPv4 range, and `2001:db8::/32` is an IPv6 range. Ranges are limited in breadth: nothing broader than `/8` for IPv4 or `/32` for IPv6.